**Q: I assume the "practice setting" question in Anthropic's corporate-legal plugin is just a label for my profile and changes nothing in the outputs. Right?**

No, it changes how the plugin talks about escalation everywhere. In the corporate-legal plugin from the anthropics/claude-for-legal repository, the practice setting you give during the cold-start interview (the plugin's setup conversation) feeds the escalation framing of every skill, meaning the way a skill tells you to bring in someone else. An in-house user gets "loop in GC." Someone at a solo or small firm gets "call outside counsel." A clinic user gets "route to supervising attorney." The answer also decides how the interview's later escalation questions are phrased for you.